**Moving a credential's expiry from April to May (Managed Agents vaults, Ruby)**

A Slack credential in a Claude Managed Agents vault (beta) was stored with `expires_at: "2026-04-15T00:00:00Z"`. A refresh then yields `"xoxp-new-..."` as the access token, `"xoxe-1-new-..."` as the refresh token and an expiry of `"2026-05-15T00:00:00Z"`. Ruby code records them on the existing credential: the access token and expiry go directly in `auth` beside the `"mcp_oauth"` type, and the refresh token goes in the nested `refresh` hash. The method that accepts this is `client.beta.vaults.credentials.update`.

```ruby
new_auth = {type: "mcp_oauth", access_token: "xoxp-new-...",
            expires_at: "2026-05-15T00:00:00Z",
            refresh: {refresh_token: "xoxe-1-new-..."}}

client.beta.vaults.credentials.update(credential.id, vault_id: vault.id, auth: new_auth)
```